**I made a tunnel in the Claude Console, but it isn't listed among my claude.ai connectors. Does that mean it isn't active yet?**

Its absence from claude.ai tells you nothing about its state, because MCP tunnels created through the Console are not available as connectors there. Reaching private Model Context Protocol (MCP) servers from claude.ai takes a separate MCP tunnel in Claude Enterprise.

On Claude Platform, where MCP tunnels are in research preview, a tunnel counts as active when two conditions hold: it has an active CA certificate, and your tunnel stack (cloudflared and the proxy, running inside your network) is connected. From then on, the MCP servers behind it are reachable from Claude Managed Agents and from the Messages API.